**Code review: a storage migration script for self-hosted Claude Managed Agents on GKE**

A teammate submitted this script for steps 4 and 5 of moving sandboxes from the Agent Sandbox add-on's `v1alpha1` API to `v1beta1`:

```bash
kubectl patch crd sandboxes.agents.x-k8s.io --subresource=status \
  --type=merge -p '{"status":{"storedVersions":["v1beta1"]}}'
kubectl -n cma get sandboxes.agents.x-k8s.io -o name |
  while read -r object; do kubectl -n cma patch "$object" --type=merge -p '{}'; done
```

**Blocking: the order is reversed.** The custom resource definition (CRD) patch declares `v1beta1` the only stored version. Kubernetes never verifies that the objects were stored that way first, and anything missed becomes unreadable and undeletable once `v1alpha1` is gone. Patch the objects first.

**Blocking: the scope is too small.** The object pass has to cover four types in all namespaces:

```bash
for type in sandboxes.agents.x-k8s.io sandboxclaims.extensions.agents.x-k8s.io \
  sandboxtemplates.extensions.agents.x-k8s.io \
  sandboxwarmpools.extensions.agents.x-k8s.io; do
  kubectl get "$type" -A \
    -o jsonpath='{range .items[*]}{.metadata.namespace} {.metadata.name}{"\n"}{end}' |
    while read -r namespace name; do
      kubectl -n "$namespace" patch "$type" "$name" --type=merge -p '{}'
    done
done
```

**Missing: an exit condition.** One pass proves nothing. Resolve whatever caused a refused patch, then rerun until each output line ends in `patched (no change)`.

**Missing: three CRDs.** After the loop is clean, apply the `storedVersions` patch to `sandboxes.agents.x-k8s.io` and also to `sandboxclaims.extensions.agents.x-k8s.io`, `sandboxtemplates.extensions.agents.x-k8s.io`, and `sandboxwarmpools.extensions.agents.x-k8s.io`. These four commands run once for the cluster. Without them, later GKE versions refuse new sandboxes.

**Question for the author.** Does any other application on this cluster use Agent Sandbox? If so, its objects must be migrated before the cluster-wide loop runs.